It is Saturday, the administrator of a wine importer is hard to reach, and a developer has just fixed a wrong value in the install that lets Claude query cellar stock. Can the fix go out without new tokens?

For a Claude Enterprise MCP tunnel, the credentials stage can be skipped in two cases. The first is that only the domain was wrong. The second needs all three of these conditions:

- The install's connect token appears on the correct tunnel's page.
- The fingerprint of its certificate authority (CA) appears there too and is not revoked.
- Setup never passed using another tunnel's setup token.

In either case, the developer moves from editing the value directly to deploying it. If the ID was wrong and any one condition fails, the install needs credentials for the correct tunnel first. The tunnel's page is opened by an Owner in claude.ai.